**Q: I maintain a pile of bash scripts that build JSON in heredocs, send it to the Claude API with `curl` and pipe the result through `jq`. Which parts go away if I port them to `ant`?**

Both ends of that pipeline go away. On the request side, the Anthropic CLI (`ant`) builds the body from typed flags, or from YAML that you pass on stdin, so the hand-written JSON heredocs are no longer needed. On the response side, the `--transform` flag extracts fields directly, which removes the `jq` step. Note that `--transform` takes a GJSON path, so your existing extraction logic has to be expressed as GJSON paths when you port it. Each Claude API resource that your scripts call has its own `ant` subcommand.